Testing before provisioning is a recommended practice for owners who manage skills for a Claude organization on a Team or Enterprise plan. Provisioning means adding a skill through Organization settings > Plugins & skills, which makes it available to everyone in the organization. Before taking that step, the owner uploads the skill to their own account and tries it there. This trial run verifies that the skill works as expected while it is still on one account and has not yet been distributed organization-wide.